A bookkeeper has written instructions that teach Claude her firm's way of reconciling monthly accounts, and she wonders which part of the file decides whether Claude picks those instructions up at all. Her instructions are a skill, defined in a SKILL.md file that opens with a frontmatter block holding a name and a description.

The skill-creator skill, in Anthropic's claude-plugins-official GitHub repository, points to the description field. It calls that field the primary mechanism that determines whether Claude invokes a skill. For that reason, skill-creator tells Claude to offer to optimize the description for better triggering accuracy after it has created or improved a skill. Skill-creator's own frontmatter shows the shape, shortened here to the first sentence of its description:

```
---
name: skill-creator
description: Create new skills, modify and improve existing skills, and measure skill performance.
---
```